The `/draft-response` skill, part of the customer-support plugin in Anthropic's knowledge-work-plugins repository, names four situations for escalating to product or engineering. They are a bug that is critical and blocking the customer's business, a feature gap that is causing a competitive loss, a customer with unique technical requirements beyond standard support, and integration issues that require engineering investigation.